**We have both Claude Enterprise and Claude Console workloads. Same visibility for each?**

*I've integrated the Compliance API chat endpoints already and expected Console traffic to appear alongside.*

Visibility differs. The chat, message, file, and session endpoints (local and remote) serve only Claude Enterprise content. For Claude Console workloads, and for Claude API workloads that authenticate with an API key, the Compliance API shows administrative and resource events in the Activity Feed, its log of who did what and when. It doesn't expose the prompts or the model's responses for those workloads. One exception exists: a flagged message returned by the Safety Cases API. Apart from that case, expect events for your Console and API-key traffic, and message content for your Enterprise users alone.